An audit that looks only for the suffixes `20250929` and `20251101` will miss some usage affected by two Claude API retirements. Those suffixes belong to `claude-sonnet-4-5-20250929` (Claude Sonnet 4.5, notice dated September 30, 2026) and `claude-opus-4-5-20251101` (Claude Opus 4.5, notice dated November 23, 2026). Each model also has an ID with no date, and each notice stated that the retirement included it, because the model behind it is the same. The search should also cover `claude-sonnet-4-5` and `claude-opus-4-5`.